**Overriding an author's request to load tools upfront**

An MCP server's author can ask Claude Code to load a tool upfront by marking it like this in its `tools/list` entry:

```json
"_meta": {
  "anthropic/alwaysLoad": true
}
```

If your configuration says nothing on the matter, tools marked this way go into context upfront. You can defer them, together with the rest of the server's tools, so that Claude finds them only through tool search. On Claude Code v2.1.287 or later, do this by adding `"alwaysLoad": false` to that server's entry in your MCP configuration.